Noor Siddiqui is writing a troubleshooting card for a pharmacy-shelf restocking assistant, and one row reads "experimental Claude feature refused." She needs to know what can cause that and what the refusal looks like.

On the Claude API, experimental features are betas, switched on by name in the `anthropic-beta` request header. Two beta-related mistakes produce a refusal. Either the header carries an invalid beta name, or it carries the name of a beta that the calling organization doesn't have access to. Both come back as an HTTP `400` whose error type is `invalid_request_error`.

Her card therefore lists two checks under that one status. First, compare the header value with the exact name in the feature's documentation. Second, if the name matches, find out whether the organization has access to that beta.